**Server-side compaction and context editing for long conversations**

Server-side compaction and context editing are the Claude API features to rely on when a long Claude Fable 5.1 conversation needs trimming. They do the trimming so that application code does not edit earlier turns itself. The alternative they replace is summarizing older turns in place, which fails the prefix check (the API's requirement that everything before a thinking block be unchanged) and invalidates the prompt cache from the changed point onward. The application keeps appending turns as returned and leaves the reduction to these features.